**A resumed session rejects every turn over a tool name**

Priya, a computer science student, picks up a saved Claude Code session that was created through a classmate's proxy. She is now connected directly to the Anthropic API, and each turn fails with something like this:

```text
messages.1.content.0.server_tool_use.name: Input should be 'web_search', 'web_fetch', ...
```

The saved history holds tool content that the Anthropic API doesn't accept, typically tool calls that a third-party proxy translated from another provider. Before v2.1.246, Claude Code sent that tool use and its result back to the API, so every turn of the resumed session failed with a 400 error.

Her fix is to run `claude update` and then resume the session again. From v2.1.246, Claude Code removes the unsupported content on a direct connection, leaving `[Unsupported tool content removed]` where it sat between two thinking blocks, and the session continues.